Having pulled three numbers per pixel out of a Zoom video frame, a freelance developer working for a music teacher needs the arithmetic that turns them into red, green and blue.

The WinForms part of the Zoom plugin's UI Integration Guide for Zoom Video SDK Windows (repository anthropics/knowledge-work-plugins) converts YUV420, the frame format, to RGB with ITU-R BT.601 integer formulas:

```cpp
int R = (298 * (Y-16) + 409 * (V-128) + 128) >> 8;
int G = (298 * (Y-16) - 100 * (U-128) - 208 * (V-128) + 128) >> 8;
int B = (298 * (Y-16) + 516 * (U-128) + 128) >> 8;
```

All three start from `298 * (Y-16)`, add 128 and shift right by 8 bits. Red adds `409 * (V-128)`, blue adds `516 * (U-128)`, and green subtracts both `100 * (U-128)` and `208 * (V-128)`. The conversion is needed because WinForms rendering uses the Raw Data Pipe, where the app renders the video rather than the SDK.